**Stopping a host from drawing a card around an MCP App**

A host can wrap an MCP App widget in a bordered card of its own, which makes it look like an embedded box. On Claude web the default has no border, yet other hosts have different defaults, so an app that should stay portable asks for a borderless frame explicitly. The request goes in the UI resource's `_meta.ui` object as `prefersBorder: false`:

```ts
_meta: { ui: { prefersBorder: false } }
```